Mike Chen, head of engineering at NavigateAI, named a load issue as the company's biggest "wow!" moment with Claude Tag. The problem appeared to be caused by a customer, since that customer's calls were failing, and Chen said a normal human response would be to keep chasing the customer. Claude had access to many other data sources, however, and found the cause was an uninstrumented internal cron job running at the same time. The account appears in Anthropic's November 13, 2026 guide for startups.